# How to recover when a full disk blocks a Claude Code login refresh

Claude Code can't refresh your login when there is no room on the disk that holds its config directory. The interactive message is:

```text
Could not refresh your login: the disk that holds the Claude Code config directory (~/.claude by default), or your disk quota on it, is full · Delete files you no longer need on that disk, then try again · Signing in again won't help
```

Non-interactive mode (`-p`) and the Agent SDK word it this way:

```text
Failed to refresh OAuth token: the disk that holds the Claude Code config directory (~/.claude by default), or your disk quota on it, is full. Delete files you no longer need on that disk and retry; signing in again won't help
```

**Step 1: Skip `/login`.** While the disk is full, a new login couldn't be saved, so signing in gains nothing.

**Step 2: Find the right disk.** The config directory is `~/.claude` in your home directory, unless you have set `CLAUDE_CONFIG_DIR`. Clean up the disk that holds the directory actually in use.

**Step 3: Delete files you no longer need** on that disk.

**Step 4: Retry.** Send your message again. For a script, rerun its `claude -p` command.

**Step 5: If the disk already showed free space,** you may have exhausted your disk quota or the disk's inodes, since either produces this same message. Delete your own files on that disk. Should the message return, remove many small files in preference to a few large ones. Every file occupies one inode regardless of its size, so the number of files deleted is what frees inodes.